**Evidence order versus working order**

The API's diagnosis ranks first as evidence of which history edit breaks preserved thinking, the Claude API check that ties `thinking` blocks to their earlier conversation. A diff of consecutive request bodies ranks second and a read of the code third. The work proceeds in a different sequence: diff and code read come first. They show where to look before paid replays begin, and once the API has named the shape of an edit, they trace it to a line of code.